An automation job that needs Claude rate limits might hold a service account key, and whether that key works depends on its scope. Scoped to the organization, it works, acting with the service account's permissions; a personal key scoped to the organization likewise acts with its user's permissions. Scoped to one workspace, it fails, as does a workspace key. The job could instead use a Console Admin API key or an access token carrying `org:admin`. These are the credential rules of the Rate Limits API, part of the Claude Admin API.